Two scores sit side by side in the log of a news-headline translator built on Claude: 0.68 from Monday and 0.81 from Wednesday. Monday's run used all the test articles, while Wednesday's used only the sports stories that the latest prompt edit targeted. The editor asks whether translations improved, and these numbers can't answer.

Eval hill-climbing (`/claude-api hillclimb`), the loop of changing an app and re-running a fixed eval, runs the full eval in every round: every case, at the chosen rep count (how many times each case is repeated). An edit aimed at a handful of cases is still scored on the whole set.

Running the entire set each round keeps every score in the history directly comparable, so round six can be read against round two or against the baseline. Wednesday's edit needs a pass over all the articles before its number belongs in that history.